**Keeping a Claude model comparison explicit at every step**

A cost and quality comparison across Claude models needs a known setting at each step. Leaving the token-spending level unset hands the choice to a default, and defaults are not the same on all models. The Opus and Sonnet models in the Claude Cookbook's August 9, 2026 cost optimization guide default to `high`, while another model may default elsewhere. On every Claude API model that accepts it, state the level yourself for each run through the `effort` parameter, which scales thinking and tool-use tokens.